`S3SessionStore`, the S3 reference session store in the Claude Agent SDK for Python, saves a transcript as a series of part files and orders them by the client-side wall clock. When several writer instances are involved and their clocks differ by more than 1 second, `load()` may return results out of order. There are two ways to address this before running the reference adapter in production: use NTP, or allow only a single writer per session.